**If I save Claude Platform on AWS as the Desktop 3P provider in the Enterprise Admin Console, will terminal Claude Code and our Microsoft 365 add-in follow along?**

Neither will, so find out before you save whether your organization manages those products from the console.

Claude Code running outside Claude Desktop doesn't use this connection. It takes the provider and credentials that the computer itself sets, and if the computer sets no provider, Claude Code doesn't start. Claude for Microsoft 365 has a different limit: the add-in can't connect through a Claude Platform on AWS connection at all.

The setting in question is **Inference provider** under **Organization settings > Desktop 3P > Connection** on claude.ai, which connects Claude Desktop on 3P to your Claude Platform on AWS workspace.